**Beginner question: the Claude API gave me a 500 with `api_error`. Did I break something, and who do I tell?**

This error points at Anthropic's side: something unexpected failed inside its systems. Before trying again, look at the response headers. If `x-should-retry` is `false`, don't retry the request. The Claude SDK follows that header for you, and code that calls the API without the SDK has to check it itself.

If the error persists, contact support and include the request ID, which is the `request_id` field of the JSON error response. It looks like `req_011CSHoEeqs5C35K2UUqR7Fy`.

Confirm the error type too. A 500 whose type is `timeout_error` is a timeout, which happens when a request reaches the server's time limit before the response starts.